Every new button or card in Mei's design system needs three files: the React component, its tests and a Storybook story. She is tired of copying old ones and renaming things by hand. The claude-code-setup plugin's skills reference shows an example Claude Code skill, `new-component`, that scaffolds all three from templates kept in the skill's folder:

```
.claude/skills/new-component/
├── SKILL.md
└── templates/
    ├── component.tsx.template
    ├── component.test.tsx.template
    └── component.stories.tsx.template
```

The `SKILL.md` instructions tell Claude to generate the component, the tests and the story from those templates, and to fill in two placeholders:

```
Replace {{ComponentName}} with the PascalCase name.
Replace {{component-name}} with the kebab-case name.
```

The frontmatter sets `disable-model-invocation: true`, which means only the user can invoke the skill. Mei runs it by typing `/new-component` followed by the component's name.